**When opening a matter in the product-legal plugin, I thought confidentiality was just a choice between standard and heightened. Is that everything, and what matter types are on offer?**

There are three confidentiality levels, not two. The intake run by the `matter-workspace` skill in Anthropic's claude-for-legal product-legal plugin offers standard, heightened and clean-team, and heightened prompts extra care in cross-matter settings. For matter type, the skill has Claude read the plugin's practice profile for typical categories; for product-legal these are launch, feature review, marketing claim review, risk deep dive, product area (standing) and other. Both questions come up when you run `/product-legal:matter-workspace new <slug>`.